**Where reference material costs least on the Claude API**

How often requests actually need a reference document decides where it should live. Suppose nearly every claim that an insurance agent handles requires a rule from the underwriting manual. Fetching it on demand would add a tool turn to most tasks, so the less expensive choice is to leave it in the system prompt, covered by prompt caching, which reuses tokens instead of reprocessing them. Suppose instead that the manual is large and only an occasional claim depends on it. Sending it every time is then the costlier option, and the better design is retrieval through a tool.